**Counting empty slots in vending machines**

Restocking crews photograph each vending machine, and an app asks Claude which rows are empty. The pictures arrive at the camera's full resolution, and the image input costs far more than such a simple question suggests.

Vision inputs on the Claude API are tokenized by pixel area, at roughly one token per 28×28 patch. Cost therefore scales with resolution and not with how much information the picture holds. The same applies to PDFs sent at full resolution.

The app should downscale each photo before sending it, to the size the task needs. A safe default is 1280×720, which caps an image near 1,200 tokens. That figure comes from the current formula and should be verified against Anthropic's Vision docs. Running the app's eval after the change confirms that empty rows are still visible at the smaller size.